TreppMCP, Trepp's connector on the Claude marketplace, is described by Trepp as bringing "four decades of trusted commercial real estate and structured finance intelligence to your AI." The listing also addresses people who are not Trepp clients. It directs them to request access to TreppMCP at https://www.trepp.com/request-more-info-on-treppmcp-claude.